Claude profiles, in beta on Ultra plans, hold up to 100 artifacts each, and some artifacts aren't eligible. You can't add artifacts from Team and Enterprise organizations. Copies of other people's artifacts are excluded too, unless the original is public or you were invited to edit it. Some older copies can't be added, and neither can some artifacts that other people edited. When other people can edit an artifact, you may need to remove their access before adding it. Adding artifacts requires an Ultra plan.